**Q: Writing a handoff checklist for the person who owns our secrets. What kinds of credentials might a Claude Managed Agents job ask them for?**

Up to three kinds, depending on what the agent config uses:

1. **MCP server credentials.** Each MCP server the agent declares (GitHub, Linear, Slack and so on) needs a credential created with `vaults.credentials.create()` in a vault, the store that holds credentials. Use an existing vault or make one with `vaults.create()`.
2. **API keys.** Keys that the job uses are supplied as `environment_variable` credentials.
3. **Repo tokens.** Every repo mount takes an `authorization_token`.

Collect them at session setup, once the agent config is settled. Noting each credential while you design the agent keeps that step free of surprises. Credentials are write-only.